Nadia teaches a programming course and wants Claude Code to turn away requests for complete homework solutions, with a note telling students what to ask instead.

A `UserPromptSubmit` hook does this, since it runs on each prompt before Claude processes it. To reject a prompt, the hook returns JSON with `decision` set to `"block"`. Leaving `decision` out lets the prompt proceed.

```json
{
  "decision": "block",
  "reason": "Ask for a hint on one step instead of the full solution"
}
```

The hook can also block by exiting with code 2, and its stderr text is then handled the same way as `reason`. Nadia should write that text for the student: `reason` is shown to the user and is not added to Claude's context. The one exception applies before v2.1.328, when the hook blocks Code Mode output.